For audio on a headless Linux machine, the Zoom Video SDK bot example proposes attaching a virtual audio speaker to the session context:

```cpp
session_context.virtualAudioSpeaker = new VirtualSpeaker();
```

That line is left as a comment, to be uncommented only by someone who has written the `VirtualSpeaker` class. The active settings keep the bot's own video off with `videoOption.localVideoOn = false`, join audio with `audioOption.connect = true`, and leave it unmuted with `audioOption.mute = false`. These choices are in `main.cpp` of the Session Join Pattern example, in the partner-built Zoom plugin of anthropics/knowledge-work-plugins.